**An option for developers who control both OAuth hosts**

Claude reads discovery metadata from `/.well-known/` paths and calls a remote MCP server at its MCP path, so a connector's hosting has to account for both kinds of request. A developer who controls the MCP server host and the authorization server host alike can bring the two together instead of handling them separately. The arrangement is to place both behind one custom domain, provided that it can route requests for `/.well-known/*` and for the MCP path.